"Bring my work to [your organization]" and "Move to [your organization]" are the migration options for people who subscribed to Claude Pro, Max, or Ultra through the Apple App Store. The first appears when joining a Team by invite. In other cases, the subscriber opens Settings > Account on the web or in Claude Desktop and selects the second. Both bring chats and projects into the organization. "Start fresh" stays unavailable until the App Store plan has ended.